Paging on-call responders and creating or updating an incident in PagerDuty/Opsgenie depend on a tool being connected under the placeholder `~~incident management`. Posting status updates to the incident channel and creating a war room channel need `~~chat`. Pulling alert details and metrics, and graphing the affected metrics, need `~~monitoring`. These three conditional sets of actions belong to the incident-response skill in the Engineering plugin of Anthropic's knowledge-work-plugins repository, and each applies only if its connector is available.